Dream endpoints in Claude Managed Agents require one particular beta header, `dreaming-2026-04-21`. These endpoints serve dreams, the research preview jobs in which Claude turns an existing memory store and past session transcripts into a new, reorganized store. The `managed-agents-2026-04-01` header, which session calls use, does not grant access to dreams on its own. Applications built on the SDK get the right header set on each call.